**A pairing session: keys and client classes in Python**

Two engineers were reading a script that calls the Claude API with Anthropic's Python SDK. It opened this way:

```python
import anthropic

client = anthropic.Anthropic(api_key="your-api-key")
```

"Why is the key typed in there?" Priya asked.

Tomas said he had assumed the client could not start without it.

"It can," she said. "Drop the argument and write `anthropic.Anthropic()`. The SDK then resolves credentials from the environment."

He wanted to know what counted as the environment.

"There are three possibilities. You can set `ANTHROPIC_API_KEY`, you can set `ANTHROPIC_AUTH_TOKEN`, or you can have a profile from `ant auth login`. On a development machine that default is the one to prefer, and the key stays out of the file."

"Then what is `api_key` for?"

"It is there for when you must inject one specific key. Your script has no such need, so a hardcoded key is the wrong call."

Tomas changed the line and moved to his next question. Part of the program was being rewritten with `async` functions, and he asked whether that meant another library.

Priya said the same package covers it. The asynchronous client is a second class that mirrors the first:

```python
import anthropic

client = anthropic.Anthropic()              # synchronous
async_client = anthropic.AsyncAnthropic()   # asynchronous
```

He kept `anthropic.Anthropic()` for the existing synchronous code and noted `anthropic.AsyncAnthropic()` for the rewritten part.